**Q: I thought you couldn't see HTTP headers or status on a streamed response in the Ruby SDK. Is that still so?**

That belief is out of date. Version 1.10.0 of the Anthropic Ruby SDK, released on 2025-09-29, exposed response headers for both streams and errors. Version 1.13.0, released on 2025-10-29, added `headers` and `status` methods to `MessageStream`. The same 1.13.0 release also added handling of thread interrupts in the core HTTP client. Ruby code that reads response headers from errors or streams needs 1.10.0 or later, and code that calls `headers` or `status` on a `MessageStream` needs 1.13.0 or later.